To find out why an agent failed at a workflow that should work, Ramp examines individual runs instead of leaning mainly on aggregate benchmarks. CTO Rahul Sengottuvelu acknowledged to Boris Cherny on Office Hours that benchmarks carry plenty of cross-model information. The more useful questions for Ramp, he said, are which command the model ought to have run and what kept it from doing so, for example a context problem or lacking the right tool. The path the agent should have taken is what he called the "correct trace."